**Q: What happens on a name clash? If `lookup_user` already exists and I define `lookup_user` again in a system message, I'd guess the API rejects the duplicate.**

It does not reject a same-name definition of the same type of tool. Under the Claude API beta `inline-tools-2026-09-15`, the outcome of a `tool_addition` block that reuses an existing name depends on what the definition says. If it differs, for example in its description or `input_schema`, it replaces the tool from that message onward. If it is identical, nothing changes, which means a retry can resend it safely.

The rejection you have in mind applies to a narrower case: reusing the name for a different type of tool returns a 400. Make the update by appending a new `role: "system"` message, and leave `tools` as the first request sent it.